**Anthropic Terraform provider 0.2.0: editing expressions and outputs**

Anthropic Terraform provider 0.2.0 turned string settings such as `model.effort` into objects, so an upgrade from 0.1.0 requires editing the expressions and outputs that read those values. A string comparison becomes a null check:

```hcl
# 0.1.0
model.effort == "high"

# 0.2.0
model.effort.high != null
```

An output that passes one of these values on changes type, and configurations that read it through `terraform_remote_state` will see that change.